# Self-Test: True or False on Claude Managed Agents Configuration

Judge each statement about Claude Managed Agents (beta), then read the answer.

**1. Passing `agent="agent_abc123"` on session create locks the session to the agent's first version.**
False. A bare string selects the latest version. Fixing a version takes `{type: "agent", id, version}`, and the third accepted form is an `agent_with_overrides` object.

**2. On agent create, `model="claude-opus-5-6"` is valid without an object.**
True. The string form uses `standard` speed. Setting `speed`, `effort` or `inference_geo` requires the config object, as in `{id: "claude-opus-5-6", effort: "high"}`.

**3. An agent configured with `effort: "high"` keeps that level when one session overrides `model`.**
False. The agent's `effort` doesn't carry into a per-session `model` override. The session uses the `effort` given in the override, or the overriding model's default level when none is given.

**4. An agent on Opus 4.8 with `speed: "fast"` quietly falls back to standard speed.**
False. Fast mode was removed for Opus 4.8 and Opus 4.7, and the setting returns an error on both.

**5. Claude Opus 5 supports `speed: "fast"` everywhere Claude Opus 5.5 does.**
False. In Managed Agents, Claude Opus 5.5 supports it on the Claude API and on Claude Models on Google Cloud (Anthropic managed), while Claude Opus 5 supports it on the Claude API alone.

**6. `client.beta.environments.work.worker(...)` returns the class that can also be imported directly.**
True. It's a factory for `EnvironmentWorker`, the self-hosted worker class, offered beside `poller`, `stats` and `stop` under `environments.work`. Python imports the class from `anthropic.lib.environments`, TypeScript from `@anthropic-ai/sdk/helpers/beta/environments`, and Go from `anthropic-sdk-go/v2/lib/environments`.